# Troubleshooting: an MCP client receives no resource update notifications

**Applies to:** Model Context Protocol (MCP) specification version `2026-07-28`.

**Symptom.** A host application uses a server that exposes resources. The resources change, but no update notification reaches the application.

**Check 1: a listen stream is open.** To receive resource update notifications, the client must open a `subscriptions/listen` stream that includes the resource URIs it cares about. The request names the subscriptions wanted, such as `resourceSubscriptions` or `toolsListChanged`. Confirm that the URI of the changing resource is among those requested.

**Check 2: the server acknowledged.** After the listen request, the server sends `notifications/subscriptions/acknowledged`. It then streams `notifications/*` messages, each tagged with a `subscriptionId`. Look for the acknowledgement first and the tagged messages after it.

**Check 3: the server advertises the feature.** Capabilities are the features a party declares as supported, and each one unlocks specific protocol behavior per request. Whatever server features are implemented must appear in the server's capabilities. The same rule governs tools, which can be invoked only if the server declares tool capabilities. To see what a server offers, call `server/discover`. The reply lists supported versions and capabilities such as resource subscriptions, tool support and prompt templates. Clients are not obliged to make this call, but they may make it before any other request.

**Check 4: the right client is listening.** The host creates each client to communicate with exactly one server, and that client routes messages in both directions, manages subscriptions and notifications, and maintains the security boundary between servers. With several servers there are several clients, so open the stream from the client paired with the server that owns the resource.